**Q: Our school uses a different AI assistant. Since it's a Claude Academy course, I figure I need Claude to do the Teaching AI Fluency exercises, right?**

You don't. Claude Academy's course on teaching AI Fluency mentions Claude in many of its examples for convenience, but nothing in the course requires a specific language model or any particular company's product. Work with whichever AI assistant you prefer, including the one your school already uses. A combination of several different models or products is also fine. When an exercise such as Lesson 1's "Mapping Your Teaching Context" tells you to start a conversation with Claude, you can hold that conversation with your own assistant instead.